"Send Raw Video" is a Windows Video SDK example in the Zoom plugin, a Claude plugin for planning, building and debugging Zoom integrations. It lives in Anthropic's knowledge-work-plugins GitHub repository at `partner-built/zoom-plugin/skills/video-sdk/windows/examples/send-raw-video.md`. The example supplies C++ code that sends custom video into a Zoom Video SDK session as a virtual camera. It names `VSDK_sendRawVideo`, in Zoom's videosdk-windows-rawdata-sample repository on GitHub, as the official sample.